The failed-start count in Claude Code tracks fullscreen sessions that crashed before starting successfully, and it decides when the CLI falls back from the research preview fullscreen renderer to the classic one. Only three kinds of session are counted: those that began fullscreen because of the `tui` setting, because the user accepted the startup dialog, or because fullscreen is Claude Code's default for that setup. The count is kept per Claude Code version, and one successful fullscreen start resets it.